A sports-league scheduling startup has a fallback plan for bad network restrictions: someone drives to the office and fixes the settings from there. The CTO wants something less dependent on a car.

IP allowlisting, in beta, blocks admins and owners like everyone else, but it offers a safeguard that Anthropic recommends. It is a checkbox on the allowlist settings page, and its name depends on the product:

- Claude Console: **Allow admins to access this settings page from any IP address**
- claude.ai: **Allow owners to access this settings page from any IP address**

With the box selected, an admin (an owner in claude.ai) can fix the list from anywhere. From an unlisted address, that person can access only the allowlist settings.

There is a cost. An attacker who compromises an admin's or owner's session could also update the allowlist from a remote location.